An online bookstore runs its customer chat in one Claude API workspace and a background worker in a second one. Refused chat requests are handed to the worker, which resends them to another model along with the credit token from the refusal. Each of those retries comes back as a 400 `invalid_request_error`:

```text
fallback_credit_token: does not belong to this workspace
```

That token belongs to fallback credit, the beta feature (header `fallback-credit-2026-07-01`) for retrying a refused request on another model without paying to cache the conversation a second time. The message says that the retry came from a workspace other than the one that received the refusal.

The bookstore should send the retry from the workspace that got the refusal, which is the chat workspace. Amazon Bedrock and Claude Models on Google Cloud (Google managed) have no workspaces, and there the token is bound to the caller identity.